An intake form at a civic-events newsletter platform needs screening questions so unusual clients don't enter the default onboarding flow. The platform offers Enterprise Frontier Safeguards (EFS), in beta, on Claude Models on Google Cloud (Google managed). The standard steps cover a new end customer using the platform's product and bucket.

Five answers change the path:

- **Already has a user profile:** mark it as eligible instead of creating one.
- **Buys API access from the platform:** create the profile with `access_type` set to `passthrough`.
- **Serves Claude to their own customers:** follow the customer eligibility rules.
- **Needs their own bucket:** follow the procedure for end customers who hold the key and bucket, asking the Anthropic account team for the full steps first.
- **The product's users can't prompt the model:** follow the rules for those products.